**`ToolError` for bad computer tool input**

`ToolError` is what a computer toolset driver throws when the model's `input` is unusable, and the check is the driver's job because the Anthropic TypeScript SDK does not inspect `input`. In a `BetaAbstractComputerToolset20260801` subclass (beta), throw it for a missing or malformed field, for a `duration`, `repeat` or `scroll_amount` that the backend should not honor, and for a coordinate outside the display. Do not clamp such a coordinate.

```ts
import { ToolError } from '@anthropic-ai/sdk/helpers/beta/toolsets';
```